Marc leads design for a language school's iPhone app, and he wants the lesson call screen to look like the rest of the product. His developer worries that a heavily customized screen could stop working properly the next time Zoom's SDK is updated.

Both concerns appear in the branded custom in-meeting experience scenario of the Zoom plugin's iOS Meeting SDK skill. This partner-built Claude plugin for Zoom integrations lives in Anthropic's knowledge-work-plugins GitHub repository.

The scenario starts from a default UI parity baseline, that is, a starting point on par with the default meeting interface. Custom UI modules are then added for selected controls and views. The app also maintains a fallback path for when advanced features regress after an SDK update.

Marc's team therefore begins from that baseline, chooses the particular controls and views to brand, and keeps a fallback ready for a regression after an update.